**Q: My agent hands work off to subagents. How can I see what they said afterward? And if I delete the session, do their transcripts get left behind?**

In the Claude Agent SDK for Python, version 0.1.60 addressed both points. It added two session helpers, `list_subagents()` and `get_subagent_messages()`, for reading subagent transcripts. With them you can inspect the message chains of the subagents spawned during a session.

Cleanup changed in that release too. Version 0.1.60 made `delete_session()` cascade: it removed the sibling subagent transcript directory along with the session file, matching the TypeScript SDK's behavior. Read any subagent transcripts you want before calling `delete_session()`, since they are removed together with the session.